**Opening apps, controlling windows and simulating input**

Opening applications, controlling windows, simulating user input and working natively with the elements of the Windows user interface are abilities that one Claude marketplace listing claims for its plugin. The listing groups them under a feature about integration with the Windows operating system. The plugin in question is Windows-MCP, an open-source MCP server that links language models to Windows.